Only an Owner or Primary owner can set up inline allow-or-deny checks on prompts, because those two roles alone hold the `organization:manage` permission, and the organization must be on Claude Enterprise. A team that uses Claude through Amazon Bedrock or Google Cloud doesn't have the option, and neither does a Claude Platform organization, meaning API access through the Platform. The feature with these requirements is Inference hooks.